A gardening advice chatbot shows an odd pattern in its logs. A user types a five-word follow-up, yet the request reports thousands of input tokens. It happens in conversations where Claude looked something up online earlier.

The web search tool in the Claude Messages API explains the numbers. Search results count as input tokens, both while Claude keeps searching within a single turn and in later turns of the conversation. To continue such a conversation, the app sends the assistant's content blocks back exactly as received, including each result's `encrypted_content`, and the API restores those results in Claude's context.

The developer should budget for these tokens in follow-up turns. Stripping `encrypted_content` to save money does not work, because a missing or modified value makes the request fail with a 400 validation error. On the Claude API, these token costs come on top of $10 USD per 1,000 searches.